**Q: Style question for code review: what are the supported ways to get a specific variant out of a `ContentBlock` in Anthropic's Java SDK?**

**A:** The Claude API Java SDK offers two. The first uses `.thinking()` and `.text()`, which return `Optional<T>` and pair with `.ifPresent(...)` or `.stream().flatMap(...)`. Given a `Message` named `response`:

```java
response.content().stream()
    .flatMap(block -> block.text().stream())
    .forEach(textBlock -> System.out.println(textBlock.text()));
```

The second uses a boolean check plus an unwrap, such as `isThinking()` and `asThinking()`:

```java
for (ContentBlock block : response.content()) {
    if (block.isThinking()) {
        System.out.println(block.asThinking().thinking());
    }
}
```

What reviewers should look for is an unguarded unwrap. `asThinking()` throws when the block is a different variant, for example a text block, so the `isThinking()` check has to come first.